Nonstandard schema keywords, meaning keywords that the JSON Schema specification doesn't define, are mostly refused by Claude Sonnet 5.6 when they appear in a structured outputs schema or a strict tool's schema (a tool marked `strict: true`). The Messages API answers with a 400 error, so delete them. `nullable` needs a substitute rather than plain removal: an `anyOf` holding the original schema plus a null type.

```json
{ "anyOf": [{ "type": "integer" }, { "type": "null" }] }
```

Be careful with timing, because a tool schema rewritten while a conversation is still running counts as an edit to earlier turns.